An amateur astronomy club's assistant queues exposures on a remote telescope. Clouds can stretch a five-minute job much longer, and the developer fears that the API will give up on the call or drop the connection first.

With async tools on the Claude Messages API, neither can happen. The application answers the exposure call right away with a `tool_result` whose `status` is `"running"`, and Claude may then call the wait tool declared in `tools`. During that wait the API keeps no connection open, so there is none to drop. It also measures no timeout for the running call.

The reverse matters too: the API won't flag an exposure that never finishes. The call counts as running until a final result, meaning a `tool_result` without `status: "running"`, is in `messages`. The application does the waiting and sends that result.